Who can reach a file that someone else uploaded to a self-hosted Claude Managed Agents server? The answer turns on role, because the Files API (in preview on these servers) scopes access that way. Narrower roles, namely `developer` and `user`, stop at their own uploads and at the files of sessions they can read. Complete access, covering all files on the server, belongs to administrators and to the server API key.